The Claude Academy tutorial "Claude for nonprofits in action: AI policy" shows Claude drafting a thank-you letter for each donor on a nonprofit's donor list. A development associate shares that list with Claude, and she does so after Claude has checked her organization's own AI use policy and told her what the policy says about her question.